A procurement officer hands an AI system a long supplier contract to review. The result misses an early clause and also makes a shaky claim about a specialized area. She tries to find the single cause and can't, because there isn't just one.

The final section of the Claude Academy course "AI capabilities and limitations", titled "Putting it all together and next steps", covers this. The course describes four properties of generative AI (Next Token Prediction, Knowledge, Working Memory and Steerability) and teaches that real tasks rarely test one at a time. A long contract review strains working memory while reaching past the model's knowledge. A vague creative brief tests steerability right where next-token prediction wants to fill in something plausible. Over 3 lessons, the section shows how these collisions happen and gives a diagnostic for unexpected output.